**Refreshing early so old and new tokens overlap: good plan?**

*With other OAuth providers I refresh well ahead and let sandboxes finish out the old token's lifetime. Does Claude Platform Linked billing allow that?*

Don't count on a long overlap. In Linked billing (Claude Platform OAuth, beta), the customer's previous access token stops working within a few minutes of a refresh, and a request that still uses it gets a `401`. Write the new token to the sandbox's credentials file after each refresh.

On that `401`, the client can read the file again and send the request with the new token. The TypeScript and C# SDKs are the exception: used on their own, they let that one request fail. Send it once more, and the next request uses the new token.